**Financial Statement and Form D data in the Archil EDGAR demo**

The SEC's Financial Statement Data Sets and Form D data sets are two further quarterly series that `seed.py` loads in the Archil EDGAR demo (anthropics/claude-quickstarts), alongside insider filings. The Financial Statement Data Sets hold every number in every 10-K and 10-Q since 2009, at about 640 MB a quarter. The Form D data sets cover private offerings since 2008 and list the officers and directors of the private companies raising money. Insider filings cover SEC registrants only, yet a private company can show up in Form D. The demo's agent says what the data cannot show.